# Synchronous and Batch Requests in Zoom Scribe, Compared

Zoom AI Services Scribe, Zoom's transcription API, has two ways to start work. Of its six endpoints, one is synchronous: `POST /aiservices/scribe/transcribe`, whose operation ID is `createFastAsr`. The remaining five sit under `/aiservices/scribe/jobs` and submit, list, check, cancel and list the files of batch jobs. This comparison follows the API reference in the scribe skill of the partner-built Zoom plugin for Claude.

**Required fields.** A synchronous request needs `file` and `config` at the top level. A batch submission to `POST /aiservices/scribe/jobs` needs `input`, `output` and `config`.

**Responses.** The synchronous call returns `request_id`, `duration_sec`, `model` and `result`. A batch submission returns `job_id`, `state` and `submitted_at`, with no `result` key among them.

**Configuration.** Both requests carry a `config` object that holds the transcription options, and the two field lists overlap in six names.

| `config` field | Synchronous (common fields) | Batch job |
|---|---|---|
| `language` | listed | listed |
| `word_time_offsets` | listed | listed |
| `channel_separation` | listed | listed |
| `diarization` | listed | listed |
| `profanity_filter` | listed | listed |
| `output_format` | listed | listed |
| `timestamps` | listed | not listed |
| `segmentation_mode` | not listed | listed |

Each list therefore has seven fields, and they differ in one entry apiece. `timestamps` appears only among the synchronous fields, while `segmentation_mode` appears only among the batch fields. The reference describes the synchronous list as the common config fields, so it is not presented as complete.